Claude needs named keys to fill when it produces JSON for a schema. Suppose a developer extracting details from a sales email models the result as an open dictionary: that type names no keys at all, and the same holds for a map or a record type. The fix is to declare each field explicitly, such as `name` and `email`. The rule for structured outputs on the Claude API is that every object in the schema lists every one of its keys.